Once a month, Gabriel audits the dependencies in his agency's client projects. He keeps a long prompt in a text file, pastes it into Claude Code and hopes the work gets divided the way it was before.

A saved dynamic workflow replaces that file. A workflow is a JavaScript script that orchestrates many subagents, and for a custom task Gabriel has Claude write one by asking for it in his prompt. Once a run does what he wanted, he saves it as a command of his own: in the `/workflows` progress view, `s` saves the run's script as a command.

From then on, typing `/` lists his workflow in autocomplete alongside bundled ones such as `/deep-research`. Dynamic workflows are available on all paid plans, and on Pro he has to turn them on from the Dynamic workflows row in `/config`.